**Background results arrived, then Claude tried to deploy**

*Claude ended its turn asking whether to deploy. My loop then sent a `user` message with finished async results, and Claude's next response called the deploy tool. Should I run it?*

Not on the strength of that message. On the Claude API, after Claude ends its turn, your application can send a `user` message containing only late results, meaning async tool results that arrive later than their calls. It has the `user` role, but the user didn't write it, so it doesn't count as approval of a risky call in Claude's next response.

Refuse the deploy until your own records show that the approval passed, and fill those records from the approver, not from anything in the conversation.